Next year's headcount plan is due Friday, and a recruiting manager has only a rough list of teams and no grid to put numbers in. She would rather not lay out rows and columns herself.

Claude Sheets, the spreadsheet built into Claude, can create the grid. It is in beta on Pro, Max, Ultra, Team, and Enterprise plans, and there are two ways to start.

The first is to ask in any chat, for example: "Make a hiring budget by team and quarter."

The second starts from the Artifacts tab:

1. Go to the Artifacts tab. With the new look, open "Library" and click "New" instead.
2. Select the "Sheets" tile.
3. Describe the sheet, or start with a blank one.

A blank sheet suits her if she decides to type the first figures in by hand.